Path A, the action-first domain match in the Common Room plugin's roi-attribution skill, restricts which rep action rows may count as sourcing an opportunity. A row qualifies only with `status: "succeeded"`; rows marked `started` or `failed` cannot source anything. One contact can appear several times among the rows. The first touch that Claude reports for an opportunity is the earliest action that qualifies.